Searching your disk for a `SKILL.md` that defines Claude Code's code review will turn up nothing from the built-in command, because its instructions ship inside Claude Code. Project rules for reviews belong in a different place, a file named `REVIEW.md`. A skill whose instructions are built in this way is called a bundled skill, and `/code-review` is one of them.